A family listing, in the `merchant_agent` package of anthropics/commerce-agents, is a listing that has `options` and `variants`. Its variants carry `option_values` and `variant_of`, and these shapes are defined in `types.py`. The module `gates.py` contains the options hold, under which a family listing is priced and restocked per variant. For anyone writing a backend, the repository's `docs/backends.md` covers listings with variants and also what to return for a figure the platform cannot supply.